A team member who can open the **MCP tunnels** page in the Claude Console and read a tunnel's details is not necessarily able to archive it. View-only access of that kind comes with the developer role. Archiving changes the tunnel, so it needs someone who holds the organization's admin role. This split applies to MCP tunnels on Claude Platform, the research preview feature that connects to MCP servers running inside a private network.